# How to turn on Claude Desktop usage analytics

For Claude Desktop third-party (Desktop 3P) deployments, the Enterprise Admin Console shows how much each user uses the app, in sessions, tokens and estimated cost, and it can keep an audit record of administrator changes. These steps cover the usage side.

**Before you start**

- Usage analytics is off by default. It counts sessions and tokens in the Claude and Code tabs.
- An organization that is HIPAA-ready or has customer-managed encryption keys can't turn it on.
- You need the Owner or Primary Owner role to turn on the switch.

**Steps**

1. Go to **Organization settings > Desktop 3P > Telemetry & updates**.
2. Turn on the **Report desktop usage to this organization** switch.
3. Wait for the apps to pick up the change. A running app starts reporting at its next configuration check, which happens every 10 minutes by default.
4. Open **Organization settings > Desktop 3P > Desktop usage**, or click **Analytics** in the user menu on claude.ai.

**What happens next**

Once reporting has started, each app sends its counts to Anthropic every few minutes while it is in use and again when it quits. Anthropic stores the counts for your organization and ties each report to the user's Claude account.

**Who can view the results**

More people can read the **Desktop usage** page than can turn on reporting. Members with the Primary Owner, Owner or Admin role can open it, and so can members whose role from the **Admin roles** page includes the **Analytics** permission.